Surfacing high-intent buyers and accounts that match a company's ideal customer profile (ICP) is the stated goal of merging a customer's own CRM and trial-signup data with proprietary outside data and refining the result with AI. Onfire's Claude marketplace listing attributes this work to its Account Intelligence Graph, which joins that first-party data with the external data that Onfire holds.